Better answers or cheaper, faster ones? The developer of a Claude-powered DIY home-repair advisor with a search tool wants to see how such a trade-off appears in a record. The example status table of the Claude API eval hill-climbing loop (`/claude-api hillclimb`) shows one, with ratios measured against the round-0 baseline.

Round 1 added a "when-to-search rule". The test score rose from 0.62 to 0.70, while tool calls climbed to 4.2 (1.4×) and `$/run` to $2.97 (1.1×).

Round 2 set `effort=medium`. It scored 0.68 on test, with s/turn at 11.2 against the baseline's 19.8, 310 output tokens (0.6×) and $1.40 per run (0.5×).

These are example figures for the table layout, not a forecast for the repair advisor, whose own eval has to supply its numbers.